# How to Check Whether You Qualify to Lead an MCP Group

Every Model Context Protocol (MCP) Working Group (WG) and Interest Group (IG) has one or more Leads. In an IG the same role is called Facilitator. These steps follow the leadership requirements in SEP-2149, the group governance proposal created on 2025-01-15. It has Final status and is preserved as a historical record, so later changes are not reflected in it.

1. **Confirm your ladder standing.** The MCP Contributor Ladder, defined in the companion proposal SEP-2148, has four org-wide roles: Member, Maintainer, Core Maintainer and Lead Maintainer. Leads and Facilitators need Member status or higher. If you have not reached it, participating in a WG or IG is a recognized route to advancing on the ladder.
2. **Review your record in the topic.** You must have demonstrated sustained engagement with the area that the group's scope covers.
3. **Consider your facilitation skills.** The role requires an ability to facilitate across organizational boundaries.
4. **Commit to operations.** Leads and Facilitators alike agree to run the group's operations.
5. **Arrange sponsorship.** The group and its leadership need the backing of at least two Core Maintainers or of one Lead Maintainer. A single Core Maintainer alone does not meet the requirement.
6. **For a WG, reserve weekly time.** WG Leads additionally commit 2-3 hours per week to WG activities.

Steps 1 through 5 apply to both group types. Step 6 is stated only for Working Group Leads.